**A browser tool server that will not connect at one company**

An agency developer ships the same web-testing agent to several client companies. It includes a tool server defined in the app's own code, and he named it after Claude's browser product. At one client the server never connects, although the code is identical everywhere.

The server's name is the likely cause. Version 0.3.321 of the Claude Agent SDK for TypeScript changed how it treats an SDK MCP server, meaning a Model Context Protocol server supplied through the SDK, when it is named `claude-in-chrome`. A server with that name follows the organization's Claude in Chrome policy. Where the policy denies it, the server is not connected.

His next step is to ask that client's administrator what the organization's Claude in Chrome policy says, before he spends time debugging the server code.